### Choosing how Claude Code counts context categories

Claude Code has two ways to count the tokens in each context category when a TypeScript Agent SDK application asks for context usage. An application that makes no choice gets the `'full'` method, and the alternative is `'summary'`. The choice is passed to `getContextUsage()` through its optional `detail` argument, which is available from Agent SDK v0.3.257 onward.

```typescript
// q is the Query object that query() returned
const usage = await q.getContextUsage({ detail: 'full' });
```